# Worked example: debugging a first afternoon with the road trip planner

A developer has provisioned the road trip planner quickstart from `anthropics/claude-quickstarts`, a chat app on Claude Managed Agents in which a planner agent can hand an itinerary to a reviewer agent. Four problems come up.

**Events land in clumps.** She is reaching the app through a proxy, and nothing renders until the turn ends. End-of-turn bursts mean a proxy is buffering the SSE (server-sent events) response, so she follows the quickstart's advice and uses `next dev` directly on localhost first.

**A vendor call fails.** She had edited the environment's networking, and the session now reports a `session.error` of `credential_host_unreachable_error`. That error means a vault credential allows a host that the environment's networking does not. The credential and the environment each have an `allowed_hosts` list, and both must name the vendor host, such as `api.windy.com`.

**A model is rejected.** Her request names a model absent from `src/lib/models.ts` and gets a 400 with `model must be one of: ...`. She adds it to that list, which the picker and the server check both use.

**No review happens.** An itinerary arrives and the app's rail shows no thread events. Two causes are possible: the question was small enough for the prompt's "skip the review" branch, or the planner's roster is empty. She asks for a full multi-day itinerary and checks the roster, which should show the reviewer's ID and version:

```bash
ant beta:agents retrieve --agent-id "$(jq -r '.resources["./agents/roadtrip-planner.md"].id' claude-lock.json)" --transform multiagent
```